Background mode for computer use, the beta in which Claude operates Mac apps while the user works in another window, has a stated purpose. Anthropic says it is for tasks that don't have a connector. The company gives two examples of such tasks: an internal dashboard and a legacy portal. In these cases Claude works with the app by clicking, typing, and opening it.